**Where to set `autoModeClassifierModel`**

`autoModeClassifierModel` chooses the Auto mode classifier model for tasks and Code sessions in Claude Desktop on 3P. Set it where your devices get their configuration:

- **MDM profile or bootstrap server**: add the key to the profile or to the server's response.
- **In-app configuration window**: enter the ID in the **Auto mode classifier model** field under **Capabilities**.
- **Enterprise Admin Console**: open **Organization settings**, go to the **Capabilities** page under **Desktop 3P**, enter the ID in the **Auto mode classifier model** field, and click **Save changes**.

A device on the console's configuration ignores the key from the other sources.